# Where Enterprise Frontier Safeguards stops

Enterprise Frontier Safeguards (EFS), in beta, is Zero Data Retention (ZDR) for eligible organizations using Claude's most capable models. It has three boundaries, drawn around features, content and organizations.

## The feature boundary

Inside a workspace configured for EFS, Messages API requests are covered regardless of model. Coverage ends at data that a Claude Platform feature stores for its own use. Claude Managed Agents sessions, Batch API results, Files API uploads and code execution containers are examples. Being part of a Messages API request does not change this: when such a request runs code execution, the request is covered and the container is not.

## The content boundary

Protected health information (PHI) must stay out of any workspace that uses EFS. EFS is not a HIPAA-eligible service, and it sits outside the organization's Business Associate Agreement (BAA).

## The organization boundary

On Claude Platform, accepting the terms grants EFS only to organizations that do not process PHI. Having a BAA with Anthropic creates no exception.

A specific instruction applies to a company that holds both a BAA with Anthropic and Legacy ZDR, the older arrangement in which Sealed Safety Data is not retained. Such a company uses EFS in a new organization. It does not confirm that its current organization is free of PHI, and that holds for both channels where the confirmation could be made, the Verification Portal and the account team.